**Checklist: Claude Code's diff panel is missing, different or out of date**

The diff panel is the side view that `/diff` opens in Claude Code. It lists changed files with added and removed line counts and shows each diff under the list. Work through the item that matches what you see.

**`/diff` doesn't open the panel.** Confirm every requirement: Claude Code v2.1.287 or later, a terminal of at least 110 columns, a git repository, and fullscreen rendering.

**It looks like an older interface.** Check `/plugin` for `cc-plugin-diff`. This built-in mod provides the diff panel and the diff dialog, and with it disabled `/diff` falls back to Claude Code's earlier panel and diff viewer.

**It doesn't open by itself.** Automatic opening, which happens once Claude starts editing files, needs 144 columns or more. After you open the panel yourself with `/diff`, later sessions open it at Claude's first file edit in any terminal that is wide enough to fit it.

**It used to open and no longer does.** You probably closed it, either by running `/diff` a second time or by clicking the `✕` in its header. A closed panel stays closed across sessions until you run `/diff` again.

**The contents seem stale.** Refreshes happen each time Claude edits a file or runs a shell command. Also check for an unfinished merge, rebase, cherry-pick or revert. During one of those, the panel keeps the changes it last read from git, so the operation's incoming changes don't flood it. The first refresh after the operation ends, such as Claude's next file edit, brings it up to date.